**Vibe Prospecting: B2B data inside a Claude chat**

Vibe Prospecting is a plugin listed in the Claude marketplace. It brings B2B (business-to-business) data into a Claude conversation. The listing sums up its purpose in one line: "Power your chat with B2B data to create lead lists, research companies, personalize your outreach, and more." A user adds it through the listing's "Add to Claude" link.

The basic action is a search. A user can look up any company or any professional, and the listing names the kinds of information that such a search gives access to:

- emails and phone numbers
- roles
- growth signals
- tech stack details, meaning the technologies a company uses
- business events
- website changes

The list is open-ended, since the listing closes it with "and more."

Four uses are named for this information. A user can find qualified leads, research prospects, create personalized outreach or identify talent. The listing states that all four take place directly within the chat.

On the quality of the data, the listing makes its own claim: Vibe Prospecting supplies B2B data that is fresh and compliant, and it does so through what it calls "a complete enrichment hub." Enrichment, in this sense, means adding further details to a record about a company or a person. The words "fresh" and "compliant" are the listing's description of its own product.